**What does the Node.js code for signing a Zoom Meeting SDK join look like, and what goes in the payload?**

The Zoom plugin in Anthropic's knowledge-work-plugins repository builds the JWT signature, the token that authenticates an app to the Meeting SDK, with the `jsrsasign` library:

```javascript
const KJUR = require('jsrsasign');

function generateSignature(sdkKey, sdkSecret, meetingNumber, role) {
  const iat = Math.round(Date.now() / 1000) - 30;
  const exp = iat + 60 * 60 * 2;

  const payload = {
    sdkKey: sdkKey,
    mn: meetingNumber,
    role: role,
    iat: iat,
    exp: exp,
    tokenExp: exp
  };

  const header = { alg: 'HS256', typ: 'JWT' };

  return KJUR.jws.JWS.sign('HS256',
    JSON.stringify(header),
    JSON.stringify(payload),
    sdkSecret
  );
}
```

In the payload, `sdkKey` is the SDK Client ID, `mn` is the meeting number, and `role` is 0 for participant or 1 for host. The `iat` value is set 30 seconds in the past, `exp` falls 2 hours after `iat`, and `tokenExp` equals `exp`. Both header and payload are JSON-stringified and signed with HS256 using the SDK Client Secret.